Refusal-fallback example programs, which also go by the name `fallbacks` examples, ship in the `examples/` folder of Anthropic's Python, TypeScript, Java, Go, Ruby, C# and PHP SDK repositories on GitHub. They are runnable programs that show fallback after a refusal on the Claude API in each language's own syntax. The Rust SDK repository, `anthropics/anthropic-sdk-rust`, is the single exception and does not include them.